**Two addresses for working with Zoom Scheduler**

To check the official machine-readable definition of Scheduler endpoints, a developer opens the OpenAPI JSON at https://developers.zoom.us/api-hub/scheduler/methods/endpoints.json, which is treated as canonical. To call those endpoints, the developer uses this base URL:

```
https://api.zoom.us/v2
```

Both addresses are given for the Zoom Scheduler API by the Scheduler reference in the Zoom plugin, the partner-built Claude plugin kept in the anthropics/knowledge-work-plugins repository.